Teach For America partnered in creating one of the courses in Claude Academy's Claude for K-12 collection. That course is aimed at pK-12 educators and uses the 4D Framework to develop AI fluency they can put to practical use. Anyone asking which Claude Academy course was created with Teach For America is looking for "AI Fluency for pK–12 educators."